**A template for a machine with no Claude Code policy yet**

Fatima is the part-time administrator at a small publishing house that uses Claude Desktop on third-party (3P). A guide tells her to add an environment variable to Claude Code's administrator policy. She has checked the policy locations, found nothing, and doesn't know what a new file should contain.

For a machine's first Claude Code managed settings, she starts `managed-settings.json` from this example:

```json
{
  "parentSettingsBehavior": "merge",
  "env": {
    "HTTPS_PROXY": "http://proxy.example.com:8080"
  }
}
```

Her variable goes in place of the `HTTPS_PROXY` line. If the guide had asked for a key instead of a variable, the key would go in place of the whole `env` block. The `"merge"` line stays in either case, because without it Claude Code by default ignores the managed policy values that Claude Desktop supplies, such as the sandbox limits and the allowed MCP servers.